Whether you pull the file through the API or receive it from your Anthropic account team because the API isn't an option for you, handle it as confidential under your Agreement with Anthropic. Use it for nothing except checking which of your customers ("end customers") qualify for zero data retention (ZDR). Pass it only to those inside your organization who need to see it to run that check. When the account team supplies it, request the version's ID too. These rules govern Anthropic's ZDR eligibility list on Claude Platform.